`owner/*` is a repository entry form for a Claude Tag Bundle's write access list, `repositories`. It names every repository that the GitHub App reaches in the GitHub organization `owner`. Coverage isn't frozen when the entry is added: repositories that the App reaches in that organization later are covered too. The Claude Tag API is in beta and available to Claude Enterprise organizations only.